**Keeping personal context out of a team practice profile**

A company name mentioned earlier in the conversation is not to be used automatically during setup; Claude is instructed to ask first. Gaps can't be filled from ambient context, prior sessions or user memory, and setup doesn't read personal Claude history, unrelated conversations or the CLAUDE.md in the home directory. The permitted inputs are typed answers and explicitly shared documents, with personal details added only when typed or approved. These limits form the fresh professional profile rule of the cold-start-interview skill in the commercial-legal plugin, from Anthropic's claude-for-legal repository.